Older chats and sessions stay with the classic project when a claude.ai project is upgraded. An upgrade archives the classic project and creates an upgraded project in the new projects experience, but usage from any chat or session that started before the upgrade still counts under the classic project and its project tags (beta), and not under the upgraded project.